**When `doctor` refuses the Agent Proxy key's mount**

A Kubernetes Secret volume presents linked files, and the `doctor` command of the self-hosted Agent Proxy for Claude Code (public beta) won't accept them at `/etc/agent-proxy/agent-proxy-key`. Choose a different location for the Secret that holds the Agent Proxy key, as the example Deployment does:

```yaml
volumeMounts:
  - name: key
    mountPath: /etc/agent-proxy-key
    readOnly: true
```

Then point the proxy at the key file inside that mount, here `/etc/agent-proxy-key/agent-proxy-key`, by setting the environment variable `SELF_HOSTED_AGENT_PROXY_KEY_FILE`.